Adding a colon to the end of a loop line in `primes.py` can reach an application as three values: `path` set to `primes.py`, `old_str` set to `for num in range(2, limit + 1)` and `new_str` set to `for num in range(2, limit + 1):`. Claude, for example claude-opus-5-6, assembles them into a properly formatted tool use request. The application pulls them out, swaps the text in the file and reports the results back. This is the `str_replace` command of the Claude API text editor tool.